The sample matplotlib code for the valuation football field in Anthropic's initiating-coverage skill (equity-research plugin, anthropics/financial-services) uses `ax.barh` with a `left` offset so that each valuation range floats between its low and high values. It draws the current and target price lines with `ax.axvline`, labels the x-axis "Price Per Share ($)", and saves at 300 DPI on a white background.

```python
ax.barh(i, high - low, left=low, height=0.6,
        color=color, alpha=0.7, label=method)

ax.axvline(x=current_price, color='red', linestyle='--', linewidth=2,
           label=f'Current: ${current_price}', alpha=0.7)
ax.axvline(x=target_price, color='black', linestyle='-', linewidth=2,
           label=f'Target: ${target_price}')

ax.set_xlabel('Price Per Share ($)', fontsize=12, fontweight='bold')
plt.savefig('chart_32_valuation_football_field.png',
            dpi=300, bbox_inches='tight', facecolor='white')
```